**Preserved previous-turn thinking**

Previous-turn thinking blocks remain in context by default on Claude Opus 4.5 and later (Opus 5.6 included), Sonnet 4.6 and later, Haiku 5.5, Fable 5, Fable 5.1, Fable 5.2, Mythos 5, Mythos 5.1, Mythos 5.2 and Mythos Preview. On these models, a Claude API request that has thinking enabled and adds a regular user message, meaning one that isn't a tool result, leaves the messages cache valid. Older Opus, Sonnet and Haiku models strip those blocks instead.